**First time configuring tools on Claude Managed Agents. What exactly do I pass so a research helper can read files and browse, and nothing else?**

Start from everything off, then switch on five tools by name. In the Python SDK, pass this to `client.beta.agents.create(...)` (Managed Agents is in beta):

```python
tools=[{
    "type": "agent_toolset_20260401",
    "default_config": {"enabled": False, "permission_policy": {"type": "auto"}},
    "configs": [{"name": n, "enabled": True}
                for n in ("read", "glob", "grep", "web_fetch", "web_search")],
}]
```

`"enabled": False` in `default_config` turns the toolset's tools off by default, and `configs` holds the exceptions. `read` covers file reading, `glob` and `grep` cover file search, and `web_fetch` and `web_search` provide web access. The result is a read-only research worker. These settings belong to the worker alone: when a coordinator delegates to it in a multiagent session, it runs with its own `tools`.